**Q: My state has its own math standards. If there's no exact match for mine, what does the `k12-lesson-differentiation` skill base the below-level support on?**

It uses what the skill's math reference, in Anthropic's k12-teacher-skills repository, calls a partial match. This is the second step of its fallback chain, reached when a Learning Commons Knowledge Graph lookup yields no result. Claude is told to take the closest Common Core (CCSS) prerequisite standard or standards and present them as a CCSS proxy, since your framework has no exact equivalent. It also uses their learning components, which are the standard broken into smaller sub-skills. From those components, Claude is to pick the specific prior sub-skill that the Below-tier scaffold builds from.